A craft brewery's production planner lets an agent book tank time, but the head brewer wants a yes or no on each booking. The developer's first idea was to type "go ahead" into the chat and hope the agent understood.

Claude Managed Agents has a dedicated client event for that answer: `user.tool_confirmation`. It approves or rejects a tool call that is awaiting permission, which is marked by `evaluated_permission === 'ask'` on the tool-use event. The fields are `tool_use_id` (the tool-use event's `event.id`), `result` (`'allow'` or `'deny'`), and an optional `deny_message` that is used only with `result: 'deny'`. In the TypeScript SDK, the brewer's "yes" is sent like this:

```ts
await client.beta.sessions.events.send(session.id, {
  events: [{
    type: 'user.tool_confirmation',
    tool_use_id: event.id,
    result: 'allow',
  }],
})
```

A "no" uses `result: 'deny'` and can add a `deny_message` giving the brewer's reason.